A prospective customer who hears about your Linked billing app on Claude Platform (beta) before launch can't link an organization unless you have named them as a test user. The approval page turns them away. You can't loosen this rule, because the **Who can link** setting stays locked at **Test users only** until the app goes live. Should the refused person return to your app, it gets `access_denied`.